A tool set that changes mid-conversation and a per-turn reminder that is injected and then stripped can be compared directly by how much reasoning each one loses on Claude Mythos 5.2. That comparison is valid because both causes are rated tier 2. Setting either against rolling truncation, rated tier 3, is settled by the rating before any loss is considered. These ratings are the severity tiers of a Claude API preserved-thinking migration, and they attach to causes of edits, whichever conversations those causes affect.